**Which key to use for organization plugins in Claude Desktop**

Organization plugins in Claude Desktop are better configured with `allowedPluginMarketplaces`, a recommendation made with release v1.25927.0 on 2026-08-04. Administrators might still find an older key in existing managed configurations: the app went on honoring it after that release, even though it was marked deprecated and dropped from the configuration reference. That older key is `organizationPluginsUrl`.